Finding one motion in Taiwan's gazette, together with the people who proposed it and those who co-signed it, is possible with a full-text search that reaches that level of detail. The same service holds Taiwan's parliamentary attendance, floor votes, interpellations and bills. It appears in the Claude marketplace on claude.com as Twinkle Hub.